The GleanMark plugin, which gives Claude live access to U.S. trademark records, includes tools for counting and tools for gathering evidence. Its counting tools include `count_filings_by_period` and `count_trademarks_by_attributes`. Among its evidence tools are `get_coexistence_evidence`, `get_crowded_field_evidence` and `get_disclaimer_evidence`. All five names appear in the tool list on GleanMark's page in the Claude marketplace.